An estimated 2.2 million people make up the domestic workforce of nannies, house cleaners, and home care workers. Isolation is common in these jobs, there is no HR department, and few of the protections other workers take for granted reach them. These three groups of workers are represented by the National Domestic Workers Alliance, known as NDWA, which is the subject of an Anthropic customer Q&A.